In the breakdown-diagnosis skill of Claude for Manufacturing, repeated text in technicians' close-out notes is handled in two ways depending on which machines share it. Text that recurs across different makes is still shown, but it carries the label "same text on N assets — not specific to this machine" and is never cited as evidence for the failed asset. When the same failure turns up on sibling machines of the same model, it is cited, and it is presented as a fleet pattern.